`read:connectors` and `write:connector_requests` are the Enterprise Admin API key scopes for the Connectors API, which is in beta. `read:connectors` reads the organization's connectors, what each custom role allows on them, members' connector requests, and blocks. `write:connector_requests` approves and denies connector requests, and it also sets and removes blocks.